The setup process of Anthropic's On-Call Kit, which puts Claude in a team's incident channel, drafts playbooks from the team's past incidents: alert threads, pager history and postmortems. The drafts reflect what the team actually did, and the team reviews and corrects them. Every mined playbook claim carries a provenance tag, an annotation saying how many incidents support the claim, for example `(seen 2×, unverified)`.